Agentic coding forces a choice between speed and safety. A developer who approves each command stays in control, but that oversight slows everything down when sessions last for hours or run side by side. A developer who turns permission checks off moves faster and is exposed to prompt injection, scope drift and, now and then, a deleted production resource. In an article dated August 7, 2026, Anthropic claims that most, though not all, of this gap is closed by auto mode in Claude Code, where a classifier judges each action and blocks harmful-looking ones.